An agent at a public-transit app drafts service-disruption notices. It has a refined prompt, a formatting skill, a connection to an MCP server and a memory store of past wording. Its scripts now need a timetable service that isn't publicly routable, and the team fears starting over.

Claude Managed Agents (beta) lets those scripts run inside the team's network through a self-hosted sandbox, where a worker program they operate executes the bash and file tools. Leaving the Anthropic-run cloud environment preserves the agent definition, the skills and the MCP servers. Anthropic, not the worker, still connects to those MCP servers.

Memory stores also come along, downloaded to `/mnt/memory/` and synced by the worker, with one platform exception. On Claude Platform on AWS and Claude Models on Google Cloud (Anthropic managed) they don't carry over, because only cloud environment sessions can use them there.